`--max-time 600` is the curl option set in the Claude Messages API examples for Microsoft Foundry and Google Cloud (Google managed). Both of those requests are non-streaming, since their JSON bodies contain `"stream": false`. The option belongs on the curl command line rather than in the payload.

```bash
curl https://$ANTHROPIC_FOUNDRY_RESOURCE.services.ai.azure.com/anthropic/v1/messages \
    -H 'Content-Type: application/json' \
    -H 'anthropic-version: 2026-10-21' \
    -H "api-key: $ANTHROPIC_FOUNDRY_API_KEY" \
    --max-time 600 \
    -d '{"max_tokens": 1024, "messages": [{"content": "Hello, world", "role": "user"}], "model": "claude-opus-5-5", "stream": false}'
```